Some work in financial services takes up a great deal of staff time, and since May 5, 2026, a firm can begin such work from an agent that already functions. Anthropic reported this in a Claude changelog entry on that date. Ten ready-to-run templates make up the release, and together they are Anthropic's agent templates for financial services.